Zero webhook deliveries and no error is what you get when Claude Managed Agents sessions run under credentials from one Anthropic workspace while the endpoint is registered in another. Check which workspace the credentials use, either in the API key's Workspace column or from the workspace chosen by `ant auth login`, and set the picker on the Console's Webhooks page to the same one. The Linear quickstart's setup guide in anthropics/claude-quickstarts lists the cause as workspace scoping: an endpoint hears only about sessions in its own workspace.